**Should a thinking-off application stay thinking-off on Claude Sonnet 5?**

A team whose application ran Claude Sonnet 4.6 without thinking has two options on Claude Sonnet 5. The one worth trying is to keep thinking active and lower the effort level, which reduces token spend. The other is to remove thinking completely. Simply saying nothing about thinking no longer achieves that, because adaptive thinking is the default on Claude Sonnet 5. A complete shutoff requires this value in the Claude API request:

```text
thinking: {type: "disabled"}
```